When retrieving a single model from the Claude Models API, a request can carry a version string such as `2026-10-21` and a workspace ID, each in its own header. The version goes in `anthropic-version`, and the workspace ID goes in `anthropic-workspace-id`. Get a Model (`GET /v1/models/{model_id}`) defines both as optional strings. The example request for Claude Platform on AWS sends both of them.